A legal operations manager is checking how generated patent memos are labelled before they go into matter folders. She wants to know what sits at the top and whether it changes with the person who asked.

In the ip-legal plugin of Anthropic's claude-for-legal repository, the `fto-triage` skill uses a memo template for its freedom-to-operate (FTO) first look that begins this way:

```markdown
[WORK-PRODUCT HEADER]

# FTO Triage — First Pass (NOT AN OPINION)
```

The skill tells Claude to prepend the work-product header from the `## Outputs` section of `~/.claude/plugins/config/claude-for-legal/ip-legal/CLAUDE.md`, the practice profile. If the user's role is lawyer, the document is marked privileged. If not, a separate non-lawyer gate applies. That gate says the output is a research triage and not legal advice, and it adds a one-page brief to bring to an attorney alongside the full memo.